The IT coordinator at an engineering consultancy has pushed the Claude Desktop configuration to every enrolled laptop through MDM (device management software). He is now drafting a long setup guide that would walk employees through downloading the app and entering the inference provider details.

Most of that guide can go. In an MDM deployment, he distributes the Claude Desktop installer to enrolled devices with the firm's standard software-distribution mechanism, like any other app. On launch, Claude Desktop reads the managed configuration and detects the configured inference provider and credentials. The sign-in screen then offers users the option to start in Claude Desktop on 3P, the third-party mode that runs on the organization's inference provider. His guide shrinks to two steps: open the app, and choose that option on the sign-in screen.